A retired carpenter named Bernard has agreed to host his granddaughter's birthday lunch. He knows the occasion but has no shopping list, and he would like help getting from the idea to a basket of groceries.

The Carrefour plugin in the Claude marketplace addresses this case, according to its French-language listing. The listing names three starting points: "Une idée de recette, un événement à venir, le plein de courses…", that is, a recipe idea, an upcoming event or a full grocery shop. In each case the user asks Claude. The listing then promises, "Planifiez sans effort : transformez une idée en panier, en un instant", which means "Plan effortlessly: turn an idea into a cart, in an instant."

Bernard's lunch counts as an upcoming event, so he would describe it to Claude, and the listing says that idea becomes a shopping cart.